To show concretely how generic writing becomes on-brand output, Tribe AI's Brand Voice plugin for Claude Cowork pairs each bland draft with an enforced rewrite and then adds notes on what was altered and the reason for it. This pattern of draft, rewrite and annotation repeats once per content type. The collection is the file before-after-examples.md, one of the references of the plugin's brand-voice-enforcement skill, kept under the partner-built folder of anthropics/knowledge-work-plugins on GitHub.